**What does the server actually look at when a Claude Managed Agents tool is set to `auto`, and what can the verdict be?**

`auto` is the permission policy that hands the decision on each tool call to the server. The server considers the input of that particular call together with the session's content up to that moment. Since both change as a session goes on, the tool's name alone doesn't settle the result, and two calls to the same tool can be treated differently.

Every call ends in exactly one of three outcomes. It **runs** when the server determines it is safe, it is **denied** when the server evaluates it as high-risk, or it **pauses** for your approval when the server reaches no determination.